The director of a rural youth orchestra needs money for instrument repairs. He does not know whether a government agency or a private donor is the likelier funder, and he would like to describe the need in his own words.

The Granted plugin for Claude is aimed at this kind of search. According to its Claude marketplace listing, Granted lets users search "virtually every grant opportunity in existence" using natural language, meaning ordinary sentences. The listing names three kinds of grants that the search covers: federal, state and private foundation.

Because all three are covered, the director does not have to settle on a funder type first. After adding Granted to Claude, he could write, "Find grants for a rural youth orchestra that needs instrument repairs." The breadth of coverage is the listing's claim, and it is qualified by the word "virtually."